Users of Claude Desktop on 3P can see a new label for a managed MCP server without losing their sign-ins or their choices for its tools, provided the entry's `name` stays the same. That value is still what rules use to identify the server, and it is what versions before 20.24353.0 show. For Claude Desktop 20.24353.0 or later, the administrator puts the new label in the entry's `displayName` (**Display name**).